Google Cloud credentials, an API key and Workload Identity Federation are three of the alternatives to browser OAuth when a terminal session has to authenticate to Claude. The Google Cloud credentials apply to Claude Models on Google Cloud (Anthropic managed). Signing in from a machine with no browser is supported as well. All of these sit alongside `ant auth login` among the authentication options of the `ant` CLI for the Claude API.